Session-only changes to an agent's model, system prompt, tools, MCP servers or skills are possible in Managed Agents (beta) without editing the saved agent. On session create, pass the agent's `id`, optionally a `version`, and whichever of `model`, `system`, `tools`, `mcp_servers` and `skills` should differ. The supplied values apply to that one session. This shape of `agent` is identified by `type: "agent_with_overrides"`. Overriding `model` drops the agent's saved `effort` unless the override sets one.

```typescript
agent: {
  type: "agent_with_overrides",
  id: "agent_abc123",
  version: 2,
  model: { id: "claude-opus-5-6", effort: "low" },
}
```